Escaping angle brackets is the step that an async tool loop on Claude Platform should apply to real tool output before returning it in a Messages API `tool_result` block. An async tool loop runs slow tools in the background and delivers their output later, and that output, such as the results of a test run, is untrusted. Anthropic's Python example returns a fixed summary from its stand-in tool and flags the step with a comment: `# Real output is untrusted: escape its angle brackets.`